**When a failed turn used to look completed**

A turn that ran out of API retries, or gave up on malformed tool use, reported `completed` in the Claude Agent SDK for TypeScript until release 0.3.204. Results that exhausted a budget or structured-output retries carried no `terminal_reason` at all. The release moved the `command_lifecycle` state of commands consumed by such turns from `completed` to `cancelled`, and it named the four endings. In the order described, the new `terminal_reason` values are `api_error`, `malformed_tool_use_exhausted`, `budget_exhausted` and `structured_output_retry_exhausted`.